**Someone told me context editing summarizes old messages. True?**

*I'm new to the Claude API and trying to pick a feature for trimming a long agent run.*

No, summarizing is the job of compaction. The two features treat old context differently. Compaction replaces the older turns of a conversation with a summary that Claude writes on the server. It comes in two beta kinds: on demand, where you send a request for the summary, and at a token threshold, where the API acts when input tokens reach your trigger. Context editing writes no summary. It clears old tool results or old thinking blocks by rule. Pick compaction when older turns should live on as a summary, and context editing when old tool results or thinking blocks can be cleared.